Tool use and thinking work together in a single Claude API request, letting a model like Claude Fable 5.2 reason through tool selection and through the results it receives. The pairing comes with two limitations. First, `tool_choice` is restricted: manual extended thinking supports only `auto` and `none`, and adaptive thinking accepts forced tool use only on some models. Second, during tool use the application must send the `thinking` blocks of the last assistant message back to the API along with the tool result.